**I archived an SSH session in Claude Desktop a while ago. Can I still clean up the worktree folder it left on the host?**

You can, if you have Claude Desktop 19.39161.0 or later and your install doesn't use the Enterprise Admin Console. For the archived session, click **Delete folder** and confirm. Claude Desktop then runs the remote host's `WorktreeRemove` hook, the counterpart of the `WorktreeCreate` hook that made the folder when the session started with **Worktree** turned on.

The `WorktreeRemove` hook can delete that folder. If the folder isn't under Git, nothing but the hook can protect unsaved work in it. An administrator's settings that turn off `WorktreeCreate` turn off `WorktreeRemove` as well.